Which side gets the underscore? The developer of a TypeScript concert-setlist collector keeps mixing up two similar names while picking browser actions out of Claude's response.

In the beta browser toolset of Anthropic's TypeScript SDK, the two names are spelled differently. The driver, your subclass of `BetaAbstractBrowserToolset20260801`, exposes `toolsetName` in camelCase. The response block's field stays `toolset_name`. A loop that runs without the tool runner compares them to select the driver's calls:

```typescript
const calls = response.content.filter(
  (block): block is Anthropic.Beta.BetaToolUseBlock =>
    block.type === "tool_use" && block.toolset_name === browser.toolsetName
);
```

The type guard, `block is Anthropic.Beta.BetaToolUseBlock`, makes `calls` an array of tool-use blocks, and each one can go to `await browser.toolResult(call)`. The filter keeps a block only when it is a `tool_use` block and its toolset name matches this driver's.